**When a user message plus a system message can be accepted with tool calls pending**

Sending a `user.message` and then a `system.message` to a Claude Managed Agents session is ordinarily rejected while the session sits idle with the stop reason `requires_action`, since pending tool events have to be resolved first. One kind of session in this beta product can take that pair anyway, with the system message placed after the user message. The exception covers sessions with async tools, meaning sessions where the agent calls its tools from scripts it writes.